**Q: Does a `PermissionRequest` hook answer with `permissionDecision`, the way `PreToolUse` does? TypeScript Agent SDK.**

It uses a different shape. In the TypeScript Agent SDK, the `hookSpecificOutput` for `PermissionRequest` has a required `decision` object, and its `behavior` value selects one of two forms. With `behavior: "allow"` you may add `updatedInput` (a `Record<string, unknown>`) and `updatedPermissions` (a `PermissionUpdate[]`). With `behavior: "deny"` you may add a `message` string and an `interrupt` boolean.

```typescript
return {
  hookSpecificOutput: {
    hookEventName: "PermissionRequest",
    decision: {
      behavior: "deny",
      message: "Use the staging branch instead.",
      interrupt: true,
    },
  },
};
```

This nested `decision` is an object, unlike the top-level `decision` field of `SyncHookJSONOutput`, which is the string `"approve"` or `"block"`.